**Q: A while back my team kept hitting `thinking.type.enabled is not supported` through our gateway. Does Claude Code still give up on that error?**

Not since v2.1.121. Before that version, Claude Code didn't retry, so the error went straight to the developer.

In v2.1.121 and later, when a `400` says that the `thinking.type` value `enabled` or `adaptive` isn't supported, Claude Code retries once with the other type. A rejected `enabled` becomes `adaptive`, and a rejected `adaptive` becomes `enabled`. The `thinking` field stays in the request, and only its type changes. Later requests to that model keep the switched type until Claude Code exits.

Have your LLM gateway forward the upstream provider's error body unmodified, since most of Claude Code's retry logic matches on the error's wording.